**Installation settings for org plugins: what are the TypeScript calls, and what goes first in each?**

The Anthropic TypeScript SDK has three beta methods for a plugin's installation settings, and their first arguments differ:

```ts
client.beta.organization.plugins.installationSettings.update(target, { ...params })
client.beta.organization.plugins.installationSettings.remove(target, { ...params })
client.beta.organization.plugins.installationSettings.list(pluginID, { ...params })
```

`update` and `remove` take the target, which is the final segment of /v1/organizations/plugins/{plugin_id}/installation_settings/{target}. `update` sends a POST to that path and returns a `BetaPluginInstallationSetting`, while `remove` sends a DELETE and returns a `BetaDeletedPluginInstallationSetting`. Only `list` takes the plugin ID first. It sends GET /v1/organizations/plugins/{plugin_id}/installation_settings and returns a `BetaPluginInstallationSettingsPageCursor`.